Returning to an unfinished setup does not mean repeating it. The user is told which part of the interview they stopped at, is offered the choice of resuming or starting over, and is not re-asked anything already answered. This applies when a paused configuration is found on a later run of `/corporate-legal:cold-start-interview`, and it is how the skill behind that command, in Anthropic's corporate-legal plugin (claude-for-legal repository), instructs Claude to proceed.